A transactional lawyer facing a very long stack of deal documents worries that an AI tool will drift halfway through or paper over a missing clause with something that sounds right.

Anthropic's case study on Carvana, the online car retailer, describes a lawyer in a similar position. Carvana made the Fable model available to select power users beyond engineering. One was a senior attorney who used Fable to work across large transaction document sets, with Fable maintaining consistency even deep into lengthy reviews. The attorney particularly valued Fable's ability to distinguish between facts and estimates, and to identify gaps in the documents rather than fill them with plausible answers. The attorney explained why: “In my work, a confident wrong answer is far worse than no answer.”